**Block all desktop extensions**, the Enterprise beta control for Claude Desktop 4.29.0 or later, follows the account and not the computer. It stops desktop extensions (local MCP servers installed in Claude Desktop) for accounts in the organization, but someone who signs in with a personal account on the same computer isn't blocked. Blocking extensions for every account on a computer takes a device key, which is a setting that a device management tool installs on that computer.